An SEO consultant advises a stamp-collecting marketplace to put `www.` in front of its address everywhere, including the homepage field of its live Claude-account login. The developer figures that the edit can be undone if anything breaks.

Undoing it won't help. For a live OAuth app using Sign in with Claude, a beta service, a new homepage hostname limits sign-in to test users until Anthropic approves it. Adding, removing, or changing the hostname all trigger the limit, and that includes `www.` or another subdomain. Moving from `example.com` to `www.example.com` in the Claude Console would shut ordinary collectors out of the Claude sign-in, and changing it back doesn't lift the limit. The developer should either leave the homepage's hostname alone or plan for a period in which only test users can sign in.